If a Claude Code subagent is just for you and should follow you into every project, store it in `~/.claude/agents/`, which makes it a user subagent. If it is tied to one codebase and teammates should share and refine it, put it in `.claude/agents/` and commit it to version control, which makes it a project subagent. The choice can change later: relocating a file from the personal folder to a project's folder scopes the subagent to that one project.